"Return only the summary and the intent." is the final instruction in Anthropic's example ticket routing prompt for Claude. It closes a reminder that repeats an order set earlier in the prompt, in which the one-sentence summary comes before the label:

```text
Remember to always include your one-sentence summary before your intent output. The summary should be enclosed in <summary> tags and the intent in <intent> tags. Return only the summary and the intent.
```

The intent is the category that Claude assigns to the support request.